If `claude --dangerously-skip-permissions` is rejected inside a dev container, check which account started it. Claude Code's CLI does not accept this flag, which skips permission prompts for unattended operation, from a process launched as root. The fix lies in the dev container configuration: the `remoteUser` setting has to point to an account other than root. Any dev container meant to run Claude Code without a person approving actions needs a non-root `remoteUser` in place first.